During code review of a podcast production app, two developers disagree. Claude streams show notes and calls three of the app's own functions, and nobody is sure which of them should have their inputs delivered piece by piece.

The Claude API has a default rule that settles it. When a request is streamed and defines user-defined tools, each of those tools should set `eager_input_streaming: true`, which sends input fragments as they are generated without buffering each parameter first. A request counts as streamed when it uses `client.messages.stream(...)`, passes `stream=True`, or runs through the tool runner (beta) with streaming on. All three functions get the flag.

One condition overrides the rule: unbuffered input is not validated by the API, so a client with no way to handle invalid JSON leaves it off. Server tools and non-streaming requests are also excluded.